**Decision guide: does a finding survive `/code-review`?**

The `/code-review` command in the code-review plugin (repository anthropics/claude-plugins-official) instructs its agents to report only high signal issues. These questions trace whether a candidate finding reaches the final review.

1. **Is it one of the three accepted kinds?** They are code that will fail to compile or parse (syntax errors, type errors, missing imports, unresolved references), code that will definitely give wrong results regardless of inputs, and an unambiguous violation of a CLAUDE.md guideline file whose exact rule can be quoted. Style concerns, subjective improvements and input- or state-dependent issues are excluded.

2. **Is the agent certain?** If not, it stays silent. The command's stated reason is that "False positives erode trust and waste reviewer time."

3. **Does it appear on the false-positive list?** That list covers pre-existing issues, apparent bugs that are actually correct, pedantic nitpicks a senior engineer would not flag, and issues a linter will catch (the agent does not run the linter to verify). It also covers general quality concerns, such as lack of test coverage or general security issues, unless CLAUDE.md explicitly requires them, and CLAUDE.md issues explicitly silenced in the code, for instance by a lint ignore comment.

4. **Does the cited rule govern this file?** Compliance agents consider only CLAUDE.md files that share a file path with the file or its parents.

5. **Does validation confirm it?** Issues from bug agents 3 and 4 go to parallel subagents, given the pull request title, description and the issue. For a flag like "variable is not defined", an Opus subagent checks that this is true in the code. For a CLAUDE.md violation, a sonnet agent checks that the rule is scoped to the file and actually broken. Unvalidated issues are filtered out.